`substr(sha256(...), 0, 20)` produces the 20 characters that tie IAM role names to one bucket in the Terraform setup for Claude's Enterprise Frontier Safeguards (EFS) on Amazon S3. Do not change the line:

```hcl
role_digest = substr(sha256("${local.external_id}/${var.bucket_name}"), 0, 20)
```

A changed `organization_id` or `user_profile_id` stops the apply. Forcing it replaces the roles, and once "Test setup" has passed, Anthropic loses access to the bucket. Applying in a directory with an older setup, whose role names (such as `anthropic-efs-ingest`) have no digest, deletes those roles and also cuts access. Keep those older roles as they are and contact Anthropic.